**The same funding rules whether you send the bill or receive it**

A company can be on either end of app-billed Claude usage: charging its customers through its own app, or being charged by a vendor's app. In the first case the customer's organization supplies the money, and in the second the company's own does. Either way, Console-purchased credit for the paying organization works, invoiced organizations are invoiced, and certain promotional credits are excluded. These rules come from Linked billing, which is in beta as part of Claude Platform OAuth.